# Data Controls for Claude on Google Cloud's Agent Platform

The beta Claude API gives each user profile a set of data controls for Claude on Google Cloud's Agent Platform. These controls govern the profile's encryption keys and its storage buckets. There are two of them. The `cmek` control concerns a customer-managed encryption key, and the `storage` control concerns customer-owned storage.

Both controls are reached through one path, and the HTTP method decides whether the call reads or writes:

```
GET  /v1/user_profiles/{user_profile_id}/providers/google/data_controls
POST /v1/user_profiles/{user_profile_id}/providers/google/data_controls
```

The `GET` form is named "Get Google-Managed Data Controls". It returns the keys and buckets of the profile identified by `user_profile_id`, together with the status of each region.

The `POST` form is named "Update Google-Managed Data Controls". It can turn a control on, turn it off, or change the key or bucket that is set for a region. An update is partial: any control or region that the request leaves out stays as it is. A request that mentions only `storage`, for instance, does not alter `cmek`.

Status is tracked per region and per control. `BetaGoogleManagedCMEKRegionStatus` gives one region's status for `cmek`, and `BetaGoogleManagedStorageRegionStatus` gives one region's status for `storage`. Each of these is a union, meaning a type that takes one of several object forms, and its `type` field tells the forms apart. Both unions have five variants. Three of the five are not configured, pending and active, which for the key control are `BetaGoogleManagedCMEKRegionNotConfigured`, `BetaGoogleManagedCMEKRegionPending` and `BetaGoogleManagedCMEKRegionActive`.